**A fast worker with an Opus consultant, turn after turn**

To have a quick model do the work while a more capable one advises, the two model IDs go in different places of a Python Messages API call. The executor, `claude-haiku-5-5`, is the request's `model`, with `max_tokens=4096`. The advisor sits among your own tools:

```python
{"type": "advisor_20260301", "name": "advisor", "model": "claude-opus-5-6"}
```

Because the advisor tool is in beta, each `client.beta.messages.create` call, not only the first, passes `betas=["advisor-tool-2026-03-01"]`. This is the configuration of Anthropic's mid-conversation nudge example, which reminds the executor to consult the advisor.